**My Claude request was refused and I'm retrying on a different model with the fallback credit token. Should I adjust my beta headers to suit the new model?**

No. Fallback credit (beta) lets you retry a refused Claude API request on another model without paying to cache the conversation twice, but redemption requires the retry to send the same betas as the refused request. Don't add a beta or drop one because the model changed. A beta that differs counts as a `body_mismatch`, the same reason reported for a changed field or message, and the fix is to restore it within the token's 5 minutes. A few betas are exempt from matching, among them the `server-side-fallback` and `fallback-credit` betas. The retry still has to carry one of those.